`Warning: No commands found in plugin <name> custom directory: <path>. Expected .md files or SKILL.md in subdirectories.` is a line Claude Code writes to its debug log while loading a plugin. It means the `commands` path declared in the plugin's manifest does exist, but Claude Code found no `.md` files there and no `SKILL.md` in any subdirectory. Two fixes clear it: put the command files in that directory, or delete the path from the manifest.